A fleet-maintenance product has its scheduling agent back online, with client applications still switched off, and the administrator wants no leftover work to fire. On a self-hosted Claude Managed Agents server, he handles every session that hasn't ended, including sessions of unpaused coordinators that use the agent:

1. Send a `user.interrupt` event alone.
2. Pause a few seconds, read the session's status, and list its events with `order` (`Order` in C# and Go) set to `desc` for newest first.
3. Loop until the session is `idle` with no `session.thread_status_running` event newer than the last interrupt. An `idle` session whose newest `session.status_idle` event has `stop_reason.type` of `budget_reached` is also done.

One interrupt may not suffice. It closes open tool calls, yet the agent can then respond to an earlier message and call tools.